cloudflared's warning about UDP receive buffer sizes is a QUIC tuning hint, and it does not report an error. It might show up in an MCP tunnel deployment on Claude Platform (research preview), where cloudflared handles the outbound connection to the tunnel edge. If the tunnel won't connect and this warning is in the logs, keep looking: the common causes are a missing, expired, or incorrectly copied `TUNNEL_TOKEN` and a firewall blocking outbound TCP/UDP on port 7844.